Owen administers a shared automation service built on the TypeScript Agent SDK. A teammate edited the project's settings file, yet the agent behaves as if nothing changed, and Owen has been comparing files by hand to find out why.

From TypeScript Agent SDK v0.3.330 on, a tagged warning can tell him. An `SDKInformationalMessage` (`type: "system"`, `subtype: "informational"`) warning with `tag` equal to `settings_not_in_effect` means that some settings didn't load or were skipped. They may come from the app itself or from a user, project or local file. The `content` field gives the steps to follow.

```typescript
// inside the loop over query() messages
if (
  message.type === "system" &&
  message.subtype === "informational" &&
  message.tag === "settings_not_in_effect"
) {
  console.warn(message.content);
}
```

The warning is not raised for every invalid value, so its absence doesn't prove that all settings are valid.